Clicks keep landing slightly off target in a video producer's publishing agent. It exports clips from a desktop editor, fills in a web upload page, and sends every x and y pair from Claude through one shared mouse function.

Running both jobs in one request is supported. The browser use tool (`browser_toolset_20260801`) can be declared in the same Messages API `tools` array as custom tools and other Anthropic-provided tools, including any version of the computer use tool that the chosen model, such as `claude-opus-4-8`, accepts.

The shared mouse function is the mistake, because the two tools work independently. Browser coordinates are viewport pixels, while computer use coordinates are desktop screenshot pixels. The application should send calls whose `toolset_name` is `"browser"` to its browser automation and computer use calls to its desktop control. The browser use tool isn't currently available in Claude Managed Agents.